Billing for Claude's web search tool is counted per search rather than per result. Each search is one use, whether it returns many results or few. A search that fails with an error, such as `query_too_long` or `unavailable`, is not billed. Note that a search which succeeds but matches nothing returns an empty `content` list and is not an error. On the Claude API, uses are priced at $10 USD per 1,000, with token costs on top.